**Q: My service account key isn't limited to one workspace; it covers the whole organization. How does the Anthropic Terraform provider know which workspace to work in?**

You tell it through `workspace_id` in the provider block. Some personal keys and service account keys are scoped to the organization. Without `workspace_id`, the provider handles such a key as an organization-level credential.

Once the block sets `workspace_id`, the key acts in the workspace you named, and the provider stops with an error if the key can't use that workspace. With the argument set, the key can also manage the organization resources that accept this kind of key.

This case is the exception on the Claude API. Ordinarily the credential fixes the workspace, and `workspace_id` merely verifies it.